A mobile developer on a fitness tracker has two sets of instructions for Claude Code: her own habits for writing commit messages, and the release steps that belong to this one app. She has been retyping both at the start of each session.

Each set can become a custom Agent Skill, a directory with a `SKILL.md` file that Claude discovers and uses automatically. In Claude Code, Skills live on the filesystem and need no API upload. The location decides the scope:

- `~/.claude/skills/` holds personal Skills.
- `.claude/skills/` holds project-based Skills.

Her commit habits go in the personal directory, for example `~/.claude/skills/commit-style/SKILL.md`. The release steps go in the project, at `.claude/skills/release-steps/SKILL.md`. Should other teams want the release steps, Skills can also be shared through Claude Code plugins.